**Q: Last time we rolled out a new tool, people opened it once, stared at it and never came back. How do we avoid that with Claude?**

Anthropic calls this the cold-start problem, and its Claude adoption roadmap for financial firms says it is real. Someone who opens Claude Cowork and doesn't know what to do will close it. The recommended fix is to have champions, the people on the pilot teams, use pre-configured plugins so they get value in their first session. The roadmap's illustration is a person who opens Claude Cowork, types

```
/morning-briefing
```

and gets something useful in ninety seconds. That person, Anthropic says, returns.